**Q: Our repo settings deny `git push`, and now Claude Code won't follow up on my pull request after `/ship`. Can I just delete the rule?**

Not on your own say-so. A watch, which is Claude's continuing work on a pull request after `/ship`'s review or after you type `/steward`, won't start when a deny rule forbids a command it depends on, and `git push` is one of those. Read Claude's message first: it tells you which command is blocked and which settings contain the rule. Check with the person who put the rule in place, and remove it from those settings only if they agree. When the rule lives in managed settings, you have to ask your administrator to make the change.